**Q: What exactly goes back to Claude after a successful zoom call? Just the picture?**

In the Claude Cookbook's Python zoom tool, `handle_zoom()` returns two content blocks as the tool result. First comes a text block that states the zoomed coordinates, the size of the image Claude viewed, the crop's size in the full-resolution original and the magnified size. One run produced: "Zoomed into (0,0)-(1325,233) of the image you see at 1325x777px: a 1325x233px region of the original, returned magnified to 2576x453px." Second comes an image block holding the magnified crop (`zoomed`), which the helper `pil_to_base64()` encodes as a base64 JPEG:

```python
{
    "type": "image",
    "source": {
        "type": "base64",
        "media_type": "image/jpeg",
        "data": pil_to_base64(zoomed, "JPEG"),
    },
}
```